**Why in-memory tracking isn't enough for open calls**

A list of started calls kept only in process memory disappears with the client. Disconnects have to be expected too: connections drop, and several minutes without an event can lead the server to end the stream with no error. For these cases, a Claude Managed Agents (beta) client using async tools, where calls stay open as the agent works, writes to storage that outlives it. Each call's ID goes in ahead of starting the call, each result goes in ahead of sending it, and reconnecting follows the end of the stream.